Giving each team in Slack its own version of Claude's behavior could mean opening one channel after another in claude.ai. A Claude Enterprise organization can skip that manual editing and send the changes from code. The values being changed, such as the on or off state, the instructions and the model, are called Claude Tag settings, and the beta Claude Tag API updates them.